A gym owner has just built a skill with Claude that tallies cancelled memberships. Earlier in the session he turned down a weekly summary, and now he wonders how the tally could show up in what he reads each morning without a pile of other suggestions.

Anthropic's Small Business plugin covers this in its build-agent skill, which lists follow-ups to offer once a new skill is built. Besides `build-connector` ("connect to my ERP") for a tool that isn't connected, it suggests "brief me" to fold the new output into the daily picture, and "Monday brief" if the skill should feed the weekly one. Claude is told to offer at most three follow-ups and to skip any offer the owner already declined in that session. For the gym owner, Claude would offer "brief me" and leave out "Monday brief," which he already refused.